The `headers` field in the `auth` object of a Claude Tag `bearer` credential holds 1–16 entries. Each header has a `name` of up to 128 bytes and a `value` of up to 8,192 bytes. The Claude Tag API, which is in beta for Claude Enterprise organizations only, answers a request outside these limits with `400` and no error code.